**The example prompt in "Create brand assets"**

Claude Academy's "Create brand assets" use case includes an example prompt for a coffee shop named Morning Ritual. It gives Claude concrete specifications for each asset. The business card is 3.5" × 2" and the flyer is 18" × 24". The prompt supplies contact details, lists print specs for the card (32pt cardstock, soft-touch coating, bleeds and crop marks) and describes the desired aesthetic, which is dawn-inspired with soft watercolor circles and paper grain.